AI capabilities and limitations is a Claude Academy item that helps a learner build an accurate mental model of what large language models can and cannot do. It covers five topics: next-token prediction, knowledge, working memory, steerability, and context limits. In the "Claude for personal use" collection, it is listed under "Build your AI fluency."